A release manager's container image holds Claude Code 2.1.346, and she wonders whether updated laptops will still accept it over SSH.

When a corporate launcher (the organization's program that starts Claude Code) on an SSH host runs its own copy, some versions of Claude Desktop on 3P accept earlier releases than the one they pass:

* **20.3155.0 to 20.12914.0** go up to 13 patch releases earlier. They pass 2.1.358 and accept 2.1.345 to 2.1.388. A later Claude Desktop version can go back to 10.
* **19.28495.1 up to but excluding 20.3155.0** go up to 10 earlier, never before 2.1.341. One that passes 2.1.355 accepts 2.1.345 to 2.1.385.

Her copy fits both quoted ranges. Only the passed version is accepted for a launcher on the device itself, with `sshHostProgramsPreinstalled` set to `true`, or with configuration from the Enterprise Admin Console.